**My plan is to switch off the spend limit on a Claude Managed Agents session for an hour, then put it back. How do I toggle it?**

It isn't a toggle. You can remove a session budget (the session's hard spend cap), but removal is one-way, and a removed budget can never be re-added to that session. The removal call sets `budget` to `null`:

```bash
curl -X POST https://api.anthropic.com/v1/sessions/$SESSION_ID \
  -H "Content-Type: application/json" \
  -H "x-api-key: $ANTHROPIC_API_KEY" \
  -H "anthropic-version: 2026-10-21" \
  -H "anthropic-beta: managed-agents-2026-04-01" \
  -d '{ "budget": null }'
```

For temporary headroom, raise the cap instead by posting `{"budget": {"type": "limit", "max_list_cost": {"amount": "4000", "currency": "USD"}}}` to the same endpoint, where `"4000"` cents is $40.00. You can lower it later, provided the new cap exceeds the list cost already consumed.